When a new Claude Managed Agents session asks for async tools but involves a model that can't use them, the API refuses to create the session. You can switch to a supported model or leave `async_tools` out of the request. This failure in the Managed Agents beta is a 400 with the code `async_tools_unsupported`, and its message identifies the model and contains the words `does not support async tools`.